External Storage, in Admin API vocabulary, means the buckets registered for Enterprise Frontier Safeguards (EFS). A platform lists a customer's registered buckets by calling the endpoint with an authenticated credential:

```
GET /v1/organizations/external_storage
```

The listing accepts a filter named `user_profile_ids[]`, which selects buckets by user profile ID. That filter holds no more than 10 IDs in a request.